**Q: What does wrapping an Anthropic Java SDK call in my own OpenTelemetry span look like? I started a span but I'm not sure what else is needed.**

After starting the span, make it current and place the SDK call within that scope. End the span in a `finally` block:

```java
Span span = tracer.spanBuilder("summarize_issues").startSpan();
try (Scope scope = span.makeCurrent()) {
    // SDK call goes here
} finally {
    span.end();
}
```

`tracer` is your application's OpenTelemetry tracer, and `"summarize_issues"` is an example span name. The try-with-resources statement closes the `Scope` when the block exits, and `finally` ends the span even if the call throws. With this pattern, your span contains the Anthropic SDK span, which in turn contains the Claude API span.